**Timeline: Zoom webinar scopes from setup to wrap-up**

This timeline follows one example Zoom webinar and names the granular OAuth scope, or endpoint-level permission string, for each call an app makes along the way. The pairings come from the granular-scopes reference in the Zoom plugin of Anthropic's knowledge-work-plugins repository. Every scope below is shown in its base form and is also listed there with `:admin` and `:master` variants.

**Lining up speakers.** The app calls Add panelists with `webinar:write:panelist` and confirms the result through List panelists with `webinar:read:list_panelists`. If a speaker drops out, Remove a panelist uses `webinar:delete:panelist`, the same scope that covers Remove all panelists.

**Branding.** Creating a branding name tag uses `webinar:write:branding_name_tag`, editing it uses `webinar:update:branding_name_tag`, and removing it uses `webinar:delete:branding_name_tag`. Deleting the webinar's branding virtual backgrounds uses `webinar:delete:branding_virtual_background`.

**Invitations and materials.** Create webinar's invite links maps to `webinar:write:invite_links`, and Get webinar's token maps to `webinar:read:token`. A poll that is no longer wanted is removed through Delete a webinar poll with `webinar:delete:poll`, while Update a webinar survey relies on `webinar:update:survey`.

**Streaming.** When the app changes the state of the stream, Update live stream status uses `webinar:update:livestream_status`.

**Afterward.** List past webinar instances, under `webinar:read:list_past_instances`, and Get webinar absentees, under `webinar:read:list_absentees`, support the review. The app finishes with Get webinar tracking sources, whose scope is `webinar:read:list_tracking_sources`.